The product launch is over, and Samuel, an administrator at a consumer electronics firm, wants to wipe what Claude built up in the launch channel while keeping it available in the rest of the Slack workspace.

In Claude Tag, the Claude app in Slack, he does this by removing the channel's scope, its own entry under **Claude's access > Channels**. If the **⋯** menu on the channel's page lists **Remove this scope**, choosing it deletes the channel's sessions, memory, routines, and published artifacts.

Deleting the data doesn't necessarily silence Claude. It keeps answering in the channel, with access inherited from the workspace, when the workspace's own setting is on, or when the workspace has no setting of its own and the **Slack** page's setting is on. To stop it answering in that case, Samuel runs this in the channel first:

```
/remove @Claude
```